Working out how an email or meeting relates to a HubSpot deal involves two checks in Anthropic's Small Business plugin. Whether recent email or meeting participants are on the deal is determined from the deal's associated contacts. The topic of the email or meeting is fuzzy-matched against the deal's name, which is also shown to the user. The `crm-autopilot` skill performs both reads, and the field holding that name is `dealname`.